A print-ordering service runs its browser automation on a separate machine that can't read the application's files. Claude needs to attach a customer's artwork to a print shop's web form, so a local file path is useless there.

The `file_upload` member of the browser use tool (`browser_toolset_20260801`), an optional operation that is disabled by default, offers two ways to name files. `paths` are file paths on the filesystem of the executor, the component that runs the browser calls, and they suit deployments where the executor can read the application's files directly. `document_ids` identify files the application has staged for the browser, for deployments where it can't.

This service fits `document_ids`. The application itself defines what the identifiers mean, so the developer stages the artwork and resolves the identifier when the call arrives. That resolution should be scoped, just as with `paths`, to files staged for the current task.